**I need every Claude model with adaptive thinking and a big context window, say 200,000 tokens or more. Is there a compact way to do that in Python?**

A list comprehension over the Claude Models API results does it in the Anthropic Python SDK:

```python
[m for m in client.models.list()
 if m.capabilities and m.capabilities.thinking.types.adaptive.supported
 and (m.max_input_tokens or 0) >= 200_000]
```

It keeps models that support adaptive thinking and have a context window of at least 200,000 tokens. The leading `m.capabilities` test skips models whose `capabilities` is `None`. The context window is `max_input_tokens`, and `or 0` substitutes zero if the value is empty. Iterating `client.models.list()` directly auto-paginates, so the filter covers all models.